Why connect Claude to an outside company's server at all? The payoff is expanded capability, and it reaches end users as well as developers. Once the connection exists, services and tools that the company makes available remotely over the MCP protocol add to what a Claude API application can draw on. The servers that bring this benefit are remote MCP servers, third-party services reached through the Anthropic MCP connector API. A user should trust a server, and review its terms and security practices, before connecting.